Month after month, a team could receive and spend the full $500 USD pool of Claude API credits from its Claude Team plan without those credits bringing it closer to the next level on Claude Platform. Linking guaranteed its Claude Console organization at least Build, since the monthly amount is over $200 USD (at $200 USD or less the floor is Start). Claiming changes nothing further. Credits from Max, Ultra, and Team plans are excluded from what counts toward a higher usage tier.